**Test plan: a retrieval tool that feeds Claude search results (Messages API, Python SDK)**

*System under test.* A help bot on claude-opus-5 with a custom tool, `search_knowledge_base`, that returns `search_result` blocks. These blocks wrap passages of our own content so that Claude can cite them.

*Case 1: block shape.* For every block the tool produces, assert the four required fields: `type` equals `"search_result"`, `source` is a string, `title` is a string, and `content` is an array of text blocks.

*Case 2: block contents.* Feed the tool an article that contains a screenshot and a blank paragraph. Neither may reach `content`. The array supports no images or other media, and each item needs `type` `"text"` with a non-empty `text` string.

*Case 3: retrieval always runs.* Inspect the arguments of the first `client.messages.create` call and confirm that they force the tool, which makes the search step run on every question:

```python
tool_choice={
    "type": "tool",
    "name": "search_knowledge_base",
    "disable_parallel_tool_use": True,
}
```

*Case 4: position independence.* The `tool_use` block is not always the first item in `response.content`. Give the handler a fake response with that block in second place, and check that it is still found by:

```python
tool_use = next((block for block in response.content if block.type == "tool_use"), None)
```

*Case 5: no tool call.* Supply a response without any `tool_use` block. The `if tool_use is not None` check must skip the search.

*Case 6: wiring.* Confirm that the search receives `tool_use.input["query"]` and that the tool result is sent with `tool_use_id=tool_use.id`.